Not every client listens on the event stream. In Claude Managed Agents, currently in beta, a client that isn't waiting for `span.outcome_evaluation_end` can still learn how an outcome (the rubric-graded goal of a session) is doing by fetching the session repeatedly and reading each evaluation's result. With the Python SDK:

```python
session = client.beta.sessions.retrieve(session.id)
for outcome in session.outcome_evaluations:
    print(outcome.outcome_id, outcome.result)
```

The underlying endpoint is `GET /v1/sessions/{session_id}`, and the value to read in its response is `outcome_evaluations[].result`.